A contracts manager ends up with comma-separated output instead of a workbook, and many of the quoted clauses contain commas, quotation marks and line breaks. She needs each clause to stay within its own cell and row. The Excel Output Spec of the tabular-review skill, in Anthropic's corporate-legal plugin (repository anthropics/claude-for-legal), sets an extra requirement for CSV output.

Embedded commas, double quotes and newlines must be escaped using RFC 4180 quoting. This comes in addition to the formula injection defense that applies to Excel, Sheets and CSV alike, in which text from a document, tool result or user paste is prefixed with a single quote. CSV is the spec's fallback format for when the Office agent is unavailable and openpyxl is not installed.